**Briefing: engineering updates from the stakeholder-update skill**

Anthropic's Product Management plugin has a skill, stakeholder-update, that includes a template for reporting to an engineering team. It has five sections:

```
Shipped:
- [Feature/fix] — [Link to PR/ticket]. [Impact if notable].

In progress:
- [Item] — [Owner]. [Expected completion]. [Blockers if any].

Decisions:
- [Decision made]: [Rationale]. [Link to ADR if exists].
- [Decision needed]: [Context]. [Options]. [Recommendation].

Priority changes:
- [What changed and why]

Coming up:
- [Next items] — [Context on why these are next]
```

PR stands for pull request, and ADR for architecture decision record.

**Where the material comes from.** The skill instructs Claude to use any tools that are connected. From a project tracker it pulls the status of roadmap items and milestones, completed items, items at risk or blocked, and sprint or iteration progress. In chat it looks for relevant discussions, blockers raised in channels and key decisions made asynchronously. Meeting transcription supplies recent notes along with decisions and action items, and a knowledge base supplies meeting notes, decision documents and design reviews.

**How to write it.** Four tips accompany the template. Link to specific tickets, PRs and documents, because engineers want to click through for details. Explain the reason whenever priorities change; in the skill's words, "Engineers are more bought in when they understand the reason." State plainly what is blocking the team and what you are doing to unblock it. Omit anything that has no effect on their work.